**`s3_mount` entry in a Create Session request**

An `s3_mount` entry in the `resources` array of Create Session mounts an S3 folder into the sandbox of a Managed Agents session (beta) on Amazon Bedrock. With `mount_as` set to `read_write` and `is_output` set to `true`, it becomes a writable folder for the agent's finished work. The `{session_id}` placeholder in `s3_uri` is filled in with the session's ID. A failed mount is reported through `session.error` events.

```json
"resources": [
  {
    "type": "s3_mount",
    "s3_uri": "s3://acme-agents/outputs/{session_id}/",
    "region": "us-east-1",
    "mount_path": "/mnt/outputs",
    "mount_as": "read_write",
    "is_output": true,
    "description": "The finished claim report"
  }
]
```